A manager at a home-appliance repair service asks for proof that agent alerts work before she signs off. The engineer, who runs self-hosted Claude Managed Agents, has only "I edited the file" to offer.

Two checks give him evidence, and they show different things. The first is a test email, sent with the `check-mail` command of the `cma-server` binary inside the deployment:

```bash
cma-server check-mail -config /etc/cma-server/config.yaml -to user@example.com
```

He runs it once per recipient, replacing `user@example.com` each time. It says whether the SMTP server accepted the email. The binary's full path depends on whether the deployment uses Docker Compose or Kubernetes.

The second check is the startup log. Finding `risk detection digest email: on` there confirms that the servers use the email settings. With both results, he can turn on risk detection for the agents.